# Design note: what a passing plugin validation leaves open

Our Claude Code plugins are gated on `claude plugin validate`. A pass covers only the files that the validator read, so this note records what stays outside a run and how we respond.

**Files at the plugin root.** Validating a plugin directory doesn't check a `SKILL.md` placed at its root, so reviewers read that file by hand. A root `CLAUDE.md` is also unread, and it draws a warning.

**Symlinked content.** Links inside the named directory aren't followed. A `skills`, `agents`, or `commands` directory that is linked under the plugin root or `.claude` root yields a warning that nothing in it was read. A link to a single entry within one of those directories is passed over, and the warning for that directory counts the skipped entries that a session would load. We treat either warning as a sign of unchecked content.

**Plugins listed by a marketplace.** A run from the marketplace directory leaves closed the skill, agent, and command files of plugins that live in other directories, along with their bundled MCP server files. Errors in those files surface only when each plugin directory is validated, so the pipeline runs once per plugin.

**Submission blockers.** Findings from the checks against Anthropic's directory, such as a missing README, affect the verdict and exit code only under `--profile directory`. For plugins that we plan to submit, the gate uses that flag, which requires Claude Code v2.1.305 or later and fails the run on a problem that would get the submission refused:

```bash
claude plugin validate ./my-plugin --profile directory
```